**"Never attribute a quote to an individual"**

"Never attribute a quote to an individual" is the privacy rule in the recommended Claude Cowork prompt for engagement survey analysis. The line tells Claude to leave names off the supporting quotes that it pulls from employee responses into the one-page People brief. The practice behind it is to state the privacy rule explicitly in the prompt itself.